Knowing who checks a rule explains why it does or does not appear as a schema keyword in a request. With Claude's structured outputs (responses that obey a JSON schema) in the Claude PHP SDK, numeric and length rules, namely `minimum`, `maximum`, `multipleOf`, `minLength` and `maxLength`, are taken out of the schema, added to the field's description and checked by the SDK on the response. The Claude API enforces what stays in: `description`, `format`, `const`, `itemClass` and `minItems` (0 or 1 only). Both kinds are written in the same attribute, `#[Constrained]`.